**Q: Did spend per task differ wildly between Claude Opus 4.7, 4.8, and 5 on terminal work, and what pricing assumptions sit behind the figures?**

All three fell in one band. Claude Opus 4.7, Claude Opus 4.8, and Claude Opus 5 each cost $8 USD to $15 USD per task in Anthropic's runs of Terminal-Bench 3, a public terminal-agent benchmark, on Claude Managed Agents. The runs took place August 27 to 28, 2026, at `high` effort. Costs were re-priced request by request from usage records, at list prices and with the 5-minute prompt cache lifetime. One detail concerns Claude Opus 4.7 specifically: 11 of its 148 attempts ended at its output cap.